Tagging in a thread, ambient triage, and long-running tasks that hand back when done are three ways of working with @Claude in Slack that Anthropic demonstrates live in one of its on-demand sessions. The purpose of the demo is to show how Claude Tag works in practice. It forms part of the webinar that Anthropic titled "How Anthropic works with Claude Tag in Slack".